**When capture breaks, should I just send a plain chat message saying so?**

Sometimes my virtual desktop locks and the grab fails. I'm new to computer use (`computer_toolset_20260801`, Claude API) and figured a normal text message would do.

Answer the call itself. The failure goes back in a user message as a `tool_result` tied to the call's ID, with `is_error: true`, a brief account of the problem, and the same `toolset_name` as any other result:

```json
{
  "role": "user",
  "content": [
    {
      "type": "tool_result",
      "tool_use_id": "toolu_01A09q90qw90lq917835lq9",
      "toolset_name": "computer",
      "content": "Error: Failed to capture screenshot. Display may be locked or unavailable.",
      "is_error": true
    }
  ]
}
```

If more actions followed in that turn, don't run them; reply to each with "Not executed: an earlier computer action in this turn failed."